**A colleague mentioned that Cowork needs some Windows feature turned on. What is it, and how do I know our laptop models can handle it before our Claude for Government rollout?**

The feature is Virtual Machine Platform. Some Claude Desktop features run in a virtual machine, and Cowork needs this Windows feature. Before the rollout, enable Virtual Machine Platform on each Windows device and restart the device.

For hardware, there is a readiness check that you download from the Claude for Government documentation. Run it on one device to confirm that the hardware model can run the virtual machine. The check covers a hardware model, while enabling the feature and restarting applies to every Windows device.